**Q: My branch conflicts with its base branch, and the lockfile is a mess. What will PR Steward do about that?**

With no instructions from you, PR Steward, the Claude agent that works on GitHub pull requests you open, handles a conflict by merging the base branch into your branch. It can do the same merge when your branch has only fallen behind the base.

For lockfiles and generated files, its default is to regenerate them.

Keep in mind that these defaults are instructions to Claude, which means they state what PR Steward aims to do. Most of its defaults can be changed for everyone's pull requests in a repository by saving instructions at `.claude/skills/steward/SKILL.md`.